**What will I notice going from Claude Sonnet 5.5 up to Claude Opus 5.6?**

Price first: Claude Opus 5.6 charges more than Claude Sonnet 5.5 for both input and output.

Among the request-level changes, three stand out for Messages API code. Claude Opus 5.6 has a data retention requirement that you must meet, or requests can fail with a 400 error. Its default effort is lower than that of Claude Sonnet 5.5. It also rejects the `between_tools` thinking type, so remove that setting; omit `thinking` or use the type `"adaptive"`, and adaptive thinking runs either way.

On the Claude API, replace `claude-sonnet-5-5` with `claude-opus-5-6`, then finish the rest of the Sonnet 5.5 checklist.